**Two Ways to Run /hookify, Compared**

Hookify is a Claude plugin that creates rules to prevent unwanted behaviors. Its `/hookify` command builds rules either from explicit instructions or from conversation analysis, and the presence of an argument decides which one happens.

| | With an instruction | Without arguments |
|---|---|---|
| What the user types | `/hookify` followed by a natural-language sentence | `/hookify` alone |
| Where the rule comes from | The sentence that the user wrote | The recent conversation, which Hookify analyzes |
| Result | A rule created from the instruction | Rules auto-generated from behaviors the user has corrected |

**With an instruction.** The user states the rule directly. Two examples are `/hookify Don't use console.log in TypeScript files` and `/hookify Warn me when I use rm -rf commands`. This form requires the user to name the behavior.

**Without arguments.** The user supplies no description, and the corrections already made in the conversation become the basis for new rules. The plugin includes an agent named conversation-analyzer, whose job is to analyze conversation transcripts and find behaviors worth preventing with hooks. Invoking `/hookify` with no arguments is one of its typical triggers.

**Guidance on syntax.** Apart from the command, Hookify ships a skill called writing-hookify-rules. It is meant for moments when a user needs guidance on hookify rule syntax and patterns, or makes a request such as "create a hookify rule", "write a hook rule", "configure hookify" or "add a hookify rule".